**`access_control`, `limits`, `timeouts` and `rate_limits`**

`access_control`, `limits`, `timeouts` and `rate_limits` are four optional sections of `gateway.yaml`, the file that configures the Claude apps gateway. Taken in that order, they cover IP allow/deny rules, request size caps, upstream time-to-first-byte, and per-IP sign-in limits. A deployment can leave out any of them, in which case the gateway uses the defaults for the omitted one.